To keep session details from reaching the inference provider in Code, an administrator of Claude Desktop on 3P switches off **Allow Auto mode**. For Auto mode, that setting supersedes a deprecated true-or-false gateway key that dates from version 4.16336.0 and sends session details so the provider can check risky actions. The deprecated key shows up in the app as "Server-side Auto mode checks" and is written `inferenceGatewayAutoModeServerChecks` in managed configuration.